**The last branch of a failed update**

An insurance brokerage updates its quote-comparison plugin, and the request dies without a response. The developer has listed the plugin's versions and now has to code the decision that follows.

For a failed Create a version request in the Plugins API on Claude Platform, look at the versions newer than the `latest_version_id` recorded before the upload. If one of them is yours, go on with it and do not upload again. A version is yours when its `created_by` is an `api_actor` with your key's `api_key_id`, with `release_notes` as an added test when the key is shared or its ID is unknown. If none is yours, send the upload again.

The resend carries a known risk. If the first attempt is stored after all, the plugin ends up with two identical versions, and a single version cannot be deleted.